Mei, a developer at a game studio, started hand-writing tool definitions so her agent could write files, search a codebase and fetch web pages. Three schemas in, she wondered whether a ready-made bundle existed.

It does. Managed Agents, a beta on the Claude API, has an agent toolset, with per-tool configurations for tools such as `write`, `glob`, `grep`, `web_fetch` and `web_search`. She includes it in her Create Agent request (`POST /v1/agents`) through the `tools` array:

```json
{
  "model": "claude-opus-5-5",
  "name": "Build Helper",
  "tools": [
    {"type": "agent_toolset_20260401"}
  ]
}
```

In Anthropic's example request the entry holds nothing except its `type`, and the date suffix is part of that value. She sends the body with the required header `anthropic-beta: managed-agents-2026-04-01`.